**Where to find a Swift example of joining a Zoom Video SDK session on macOS**

Developers who want to see how a macOS app joins a Zoom Video SDK session have a Swift sample in the GitHub repository anthropics/knowledge-work-plugins. The whole join sits in a single asynchronous, throwing function that accepts the name of the session and the name of the user:

```swift
func joinSession(sessionName: String, userName: String) async throws
```

This sample belongs to the video-sdk skill of the Zoom plugin for Claude (partner-built/zoom-plugin), and its title is the macOS Session Join Pattern.